Lena runs with only her Apple Watch and talks to Claude from her wrist. On her iPhone she set voice recording sharing to "Ask each time," yet the watch has never prompted her, and she wonders whether her recordings are going to Anthropic anyway. They are not. For voice conversations with Claude on Apple Watch, the sharing choice made on the iPhone is the one that applies. With "Ask each time" selected, the watch does not ask, so nothing from those watch conversations is shared, and any recording is typically deleted within two days. Her conversations are still saved as text: the transcript goes into her chat history like a typed chat. If Lena wants a different outcome for the watch, her iPhone sharing choice is what governs it.